# How mods steer a conversation in Claude Code 2.1.333

A mod is extension code, belonging to a plugin, that works with Claude Code through `$` calls and through hooks on events. Version 2.1.333 gave mods new ways to move a conversation, to add to it and to keep values across it.

## Moving between points in the conversation

The call `$.session.load` lets a mod resume, clear, branch or rewind the conversation, and it acts between turns. A matching `session.load` event covers `/resume`, `/clear`, `/branch` and `/rewind`, and a mod can veto it. A second new event, `session.state`, reports whether the session is busy, waiting or idle, and `$.session.info()` carries the same information as `state`. Existing hooks on `*` or `session.*` hear both events.

## Adding a prompt

Mods send prompts with `$.prompt.submit`. With the new option `wait: false`, the prompt enters the running turn at its next step instead of waiting for the turn to end. The release also added `consent` to that call, together with `next.origin.isByPerson`. A prompt sent in answer to the user's press, typed command or answer counts as a turn that the user started.

## Keeping a value

Resuming, forking and rewinding raise the question of what happens to a mod's own data. Passing `lasts: "transcript"` to `$.state.set` settles it: the value comes back on resume and on fork, it follows a rewind, and it survives compaction of the conversation.